To tell an agent where its input lives, a developer takes the path given at mount time and puts `/mnt/session/uploads` in front of it. In Claude Managed Agents (beta), the Python resource entry below makes the file readable at `/mnt/session/uploads/config.json`, not at `/config.json`:

```python
{"type": "file", "file_id": "file_def456", "mount_path": "/config.json"}
```

The leading slash does not refer to the sandbox's filesystem root, because `mount_path` is resolved under the session's uploads directory.